Each morning over coffee, Tomás, a nurse who holds a little crypto, has three questions. What are his coins worth right now? What does the market look like overall? How do the two big names, BTC and ETH, stand within it?

CoinMarketCap MCP, offered as the CoinMarketCap plugin in the Claude marketplace, covers data for all three, according to its listing. It gives access to real-time cryptocurrency price quotes, which speak to the first question. For the second, it supplies global market metrics, and the Fear and Greed Index is named as one of them. BTC/ETH dominance data addresses the third. Tomás can get the plugin through the "Add to Claude" button on the listing, so the quotes, the global metrics and the dominance data come from one place.